Letting the model choose how much to think, with the effort parameter steering it, is called adaptive thinking; current models such as Claude Haiku 5.5 and Claude Sonnet 5.6 work this way. Claude Haiku 4.5 offers neither that mode nor the effort parameter. To get thinking from it, a developer sets a budget by hand through `budget_tokens` together with `thinking.type: "enabled"`, the manual mode known as extended thinking.